**Q: Where's the switch for US-only inference in Claude Enterprise, and is there anything to check before I flip it?**

The path is Organization settings > Data and privacy > US-only inference. This setting, which makes inference run on US servers across every Claude app, is off by default, so it has to be turned on there. Claude Enterprise organizations on usage-based plans can do that themselves.

Two situations call for a check first: your contract includes US-only terms, or your organization previously opted out of global routing. In either case, Anthropic advises contacting your account team to confirm your settings and pricing before you make changes. Note the billing effect as well: while the setting is on, usage on Claude Opus 4.6, Claude Sonnet 4.6, and later models is billed at 1.1x standard API rates.